**The `--network` and `--subnetwork` flags for a Claude apps gateway GKE cluster**

Passing `--network="$VPC" --subnetwork=cc-gateway-subnet` to `gcloud container clusters create` places a new GKE cluster on the VPC used by Claude apps gateway's Cloud SQL for PostgreSQL instance. In Anthropic's Google Cloud example, a working example rather than a supported production deployment, `$VPC` names that network and the database has a private IP only. Gateway pods have to sit on the same VPC to reach that address. Peering a different VPC to it is not enough on its own: Cloud SQL private IP is already a peered network, and peering is non-transitive.

```bash
gcloud container clusters create <cluster> \
  --network="$VPC" --subnetwork=cc-gateway-subnet
```